**How the deadline drives extra spend**

The larger the fraction of Claude API tasks still running at a chosen deadline, the more an application spends on duplicates, if its policy is to start another attempt at that moment. Each such task is billed for the additional run. Cancelling whichever attempt is slower reduces that amount. This is the cost pattern of hedged requests, and recorded task times show how many tasks a given deadline would affect.